**"Test setup" already passed, so tweaking the lifecycle config on our EFS bucket can't hurt now, can it?**

It can. Later checks also read the bucket's configuration. A customer-held S3 bucket for Enterprise Frontier Safeguards (EFS) on Claude Platform fails "Test setup" or a later check if it lacks a required lifecycle rule or gains an expiry rule, so neither remove nor add rules.

The Terraform file defines eleven. Eight have fixed settings. Only the three for transcripts and review files take day counts from variables, namely `transcripts_expiry_days` and `review_expiry_days`. You may change `review_expiry_days` by reapplying with `-var "review_expiry_days=<days>"`, though a lower number can expire older files already in the bucket. Keep `transcripts_expiry_days` at its default unless Anthropic gives you another number.